**Finding the official C# library for the Claude API on NuGet**

Anyone searching NuGet for Anthropic's official C# library should check two things: the package name and the version. Version 10 or higher is the mark of the official Anthropic SDK for C#, and the name to look for is simply `Anthropic`. A project that references that name at version 3.X or below is using the earlier tryAGI community client instead.

```bash
dotnet add package Anthropic
```